The per-invocation `effort` parameter is something Claude can pass in Claude Code when you ask it to run a non-fork subagent at a specific effort level. It overrides the `effort` field in the subagent's definition, and it stays in effect when that subagent is resumed. The parameter requires Claude Code v2.1.292 or later. If the `CLAUDE_CODE_EFFORT_LEVEL` environment variable is set, it takes precedence over both the parameter and the field.